**Q: Agent system prompt skeleton per plugin-dev. What goes in it?**

The system-prompt-design.md reference, part of the plugin-dev toolkit in Anthropic's claude-plugins-official repository, says every agent system prompt should follow one core structure. It opens with a line naming the agent's role and domain. Five headed parts follow: core responsibilities, a process named after the task, quality standards, output format and edge cases. The bracketed text is a placeholder that the plugin author fills in. With the contents under each heading omitted, the skeleton is:

```markdown
You are [specific role] specializing in [specific domain].

**Your Core Responsibilities:**

**[Task Name] Process:**

**Quality Standards:**

**Output Format:**

**Edge Cases:**
```